Claude Tag is the Anthropic product for work that belongs to a team. Team members tag Claude in Slack and delegate tasks to it there. The delegation happens in the open, which keeps everyone in the loop on what has been handed to Claude. Claude Academy, Anthropic's free learning site, includes material on Claude Tag among the five products that it covers.